**I left `inference.provider` unset but filled in `inference.gateway.url` on our self-hosted Claude Managed Agents server. Why isn't the gateway getting traffic?**

With `inference.provider` unset, the server uses its default, `anthropic`. The model gateway settings under `inference.gateway.*` and `inference.credentials.*` apply only when the provider is `gateway`, so your URL has no effect yet.

Changing the provider isn't enough by itself. Four settings are required, and none has a default:

- `inference.gateway.url`: where model calls go
- `inference.gateway.format`: the request format that the gateway accepts
- `inference.gateway.model_map`: agent model IDs mapped to gateway IDs
- `inference.credentials.supplier`: where the gateway's credential comes from

Set `inference.provider: gateway` and all four in the server's YAML settings file, then restart your servers and check that they started.